Customers who base significant financial decisions on workforce insights care about how much of the underlying data remains unclassified, and Anthropic describes that rate as a crucial metric for them. In one of its customer case studies, Anthropic reports that the rate fell to under 8% across industries once Claude in Amazon Bedrock handled the classification. The company that reached this level was Aura Intelligence.